An operations manager at a crypto fund has just taken over the company's TRES Finance account. She wants to know which organization she is connected to, which blockchains are no longer being collected, and how colleagues can sign in.

The tres-settings-management skill in the TRES Finance plugin for Claude Code points to the `admin` query of the TRES MCP GraphQL API. Besides `organizationSettings`, that query offers three more fields. `orgName` is the organization's display name, `disabledPlatforms` is a quick list of platforms whose collection is fully disabled, and `auth0Connections` lists the available SSO login methods. All three of her questions map onto these fields.

When only the disabled platforms matter, the skill's quick check is a single line:

```graphql
query { admin { disabledPlatforms } }
```